The Claude API bill for an online furniture store's product-tagging agent has doubled, and some runs also take longer than the merchandising staff will wait. The developer has been trimming prompts by guesswork and wants numbers to guide the next change.

Claude Platform has a cost optimization page for this at `https://platform.claude.com/docs/en/about-claude/models/optimizing-for-cost-and-intelligence.md`. It covers measured cost levers, meaning the settings and choices that move the bill, along with cache and batch savings. It compares cost per task across effort settings and across models, and it describes budget controls and gives guidance on using multiple models. For the slow runs, the same page explains how to tell the model that time matters and how to show it the elapsed time. The developer can read it through the Claude Platform docs MCP server's tools, or fetch the URL as Markdown with `curl`.